A Claude for Government user can end a sign-in on another browser or Claude application without going to it. The method is to open the Account portal, which holds the user's own account pages in the web portal, find the row for that browser or application, and select **Sign out**. The full list of places where the user is currently signed in appears on the **Sessions** tab.